Claude 101, a course on Claude Academy, suggests several everyday tasks to bring to Claude, Anthropic's AI assistant. They include sorting out what matters in today's inbox, building a timeline for a cross-country move, planning a week of dinners for a household of picky eaters, getting personalized help with a challenging class, and finding a business idea.